**What kind of company is N26? I saw it listed among Anthropic's Claude customer stories and don't know it.**

N26 is a bank. Anthropic's customer story about its use of Claude describes it as fully licensed and says it provides a 100% digital banking experience, powered by advanced digital, data and AI technologies. Its customers are described as diverse and digital-native, and they are spread across 24 European markets. The story covers how N26 has applied Claude since 2024 to work such as chargeback requests, physical claim letters and financial crime analysis.